**Handling a nonzero Claude Code exit in TypeScript**

Matching on message text is the way to detect a nonzero Claude Code CLI exit in the TypeScript Claude Agent SDK, since the SDK provides no error class for the case. The `for await` loop over the messages from `query()` is rejected with an ordinary `Error`, so a `try`/`catch` belongs around that loop, and the `catch` block can use a check like this:

```typescript
function isCliExit(error: unknown): boolean {
  return error instanceof Error &&
    error.message.includes("Claude Code process exited with code");
}
```

The full text looks like `Claude Code process exited with code 1. stderr: <tail of the CLI's stderr>`.